**Q: I'm still learning Eulerian and keep getting stuck on how to set up report queries. Can Claude check the vendor's docs for me?**

A: It can, if you use the Eulerian Marketing Platform MCP, the integration that connects Claude to a Eulerian Technologies account. The Claude marketplace listing describes a Documentation area where you ask natural-language questions against Eulerian's official documentation. The stated purpose is guidance on report queries and on platform usage. Two names in the integration's tool list relate to this kind of help: `ask_documentation_account` and `how_to_query_flat_aggregate_batch_reporting`. The second refers to flat aggregate reports, a report type that the integration also lets Claude run.